A directory widget on a construction firm's intranet shows who has Claude access, which invitations exist, and what the firm's custom roles are. Product owners now want a button that sends an invitation and another that removes a departed site manager. The developer asks whether the widget's current key is enough.

The firm is on Claude Enterprise (claude.ai), where Admin API scopes split by HTTP method. Member and invite `GET` endpoints need `read:members`, and the custom-role endpoints accept that scope too, so the display-only widget is covered by an Enterprise Admin API key with `read:members`. The new buttons call `POST /v1/organizations/invites` and `DELETE /v1/organizations/users/{user_id}`. Member and invite `POST` and `DELETE` endpoints need `write:members`. If an invitation assigns the `managed` role, whose permissions come from custom roles attached to the member's groups, the key needs `write:rbac_groups` in addition.